**Q: Before I add the Realm-X connector to Claude, I want to check my understanding. It's my own AppFolio permissions that control what happens through it, correct?**

That matches what the listing says. The AppFolio Realm-X page in the Claude marketplace states: "Your AppFolio user permissions securely govern all activity." The permissions in question are the ones that belong to the user in AppFolio. The statement covers "all activity," so it applies to everything the listing describes Claude doing through the connector: analyzing data, creating reports and presentations, building and triggering workflows, and driving actions across leasing, maintenance, accounting, and communications. The security claim is the listing's own description of the connector.